Samuel looks after a production bug-fixing agent and wants it on a newer Claude Code CLI. He searches his container for a separate CLI package to upgrade, while a dependency bot keeps merging patch-level bumps of the Claude Agent SDK without review.

For most installs, the TypeScript and Python Agent SDKs bundle a native Claude Code binary, and that bundled binary is pinned to the SDK package version. Updating the SDK is how Samuel updates the CLI, so raising the SDK version in his project is the step he was looking for.

The automatic merges are the part to change. Patch releases of the Agent SDK can include breaking changes, so he should review the changelog for his language before each update:

- TypeScript: https://github.com/anthropics/claude-agent-sdk-typescript/blob/main/CHANGELOG.md
- Python: https://github.com/anthropics/claude-agent-sdk-python/blob/main/CHANGELOG.md